Amara, a data engineer, uses a Claude Code skill that runs a long shell command. Midway through, she notices a wrong assumption and wants Claude to read her correction immediately, but she hesitates because she doesn't want to lose the running command.

The send-now key, ctrl+enter, handles this. Claude Code 2.1.286, released on September 30, 2026, changed it so that a skill's own shell command is moved to the background when you press it; before that change, the command was ended. Amara can type her correction and press ctrl+enter, and the command carries on in the background.

The same release improved send now inside a subagent's view. Pressing ctrl+enter there moves the subagent's running command to the background, so the message is read right away.